**I'm writing a small HTTP wrapper for creating enrollment URLs and want to expose the right options. Which Anthropic headers does that request accept?**

The Create Enrollment URL endpoint of the beta User Profiles API, `POST /v1/user_profiles/{user_profile_id}/enrollment_url`, lists three headers, each of them optional:

- `anthropic-version`, a string such as `2026-10-21`
- `anthropic-beta`, an array of `AnthropicBeta` values
- `anthropic-workspace-id`, a string

A typical request on Claude Platform on AWS sends `anthropic-version: 2026-10-21` and fills `anthropic-workspace-id` with the AWS workspace ID, alongside its SigV4 authentication.

Your wrapper should also reflect where the endpoint belongs. It creates the Verification Portal link for a user profile's end customer from Claude Platform on AWS; on the Claude API, an action URL is created instead.